Token counts per laptop, updated while people work: that is what an infrastructure engineer at a mapping company wants from his team's Claude Code and Cowork use. His first idea is to fetch past conversations on a timer and estimate the numbers.

A stream suits the job better. Claude Code monitoring and Cowork's OpenTelemetry logging send per-event telemetry, including token, cost, and host metadata, as activity occurs. The destination is a collector, a receiving service that he runs himself.

The Compliance API works in the other direction. It returns retained per-session transcripts from Anthropic when a client requests them, and it works with an existing Compliance Access Key; its session endpoints serve Claude Enterprise data only. He would use telemetry for the live token and cost view, and call the Compliance API when he needs to read what a session contained.